To keep costs in check, a developer at a moving-quote company plans to start each agent run freely, watch it for a few minutes, and attach a dollar ceiling only to the runs that drag on.

That plan fails with Claude Managed Agents, because a budget can't be added after the session is created. The spending cap has to travel with the creation request. In the Anthropic Rust SDK it is `.budget(BetaManagedAgentsBudget::limit(cap))` on `SessionCreateParams`, where `cap` is a `BetaMonetaryAmount` counted in cents:

```rust
// 1000 cents, so $10.00
let cap = BetaMonetaryAmount::builder().amount("1000").currency(BetaCurrency::Usd).build();
let params = SessionCreateParams::builder()
    .agent(&agent_id)
    .environment_id(&environment_id)
    .build()
    .budget(BetaManagedAgentsBudget::limit(cap));
let session = client.beta().sessions().create(params).await?;
```

The call is part of the beta API under `client.beta()`. Since the developer can't tell in advance which quotes will run long, every session that might need a ceiling gets one at the start.